Reviewing her team's tooling, a sales manager worries about two failures: a message that congratulates a prospect on funding that never happened, and a thinly researched contact dropped into an automated series of emails.

The Common Room plugin, partner-built and published in Anthropic's knowledge-work-plugins GitHub repository, addresses both in its compose-outreach skill. The instruction to Claude reads: "Never reference a signal that Common Room or web search didn't return, and don't offer enrollment without a real hook." A signal is a piece of evidence about the target, such as product activity, a community question or a job posting; a hook is one of the strongest signals, chosen to build the message around. Enrollment means adding the contact to a sequence, which sends real outreach on its own schedule. So Claude may cite only what those two lookups returned, and it withholds the enrollment offer when no real hook exists.